A newly hired clinic coordinator at a Banner Health medical office needs to draft a staff announcement and find an answer inside a long document. A colleague tells her the organization has its own AI tool for work like this.

That tool is BannerWise, Banner Health's enterprise AI platform, powered by Claude Sonnet 4.5. According to Anthropic's case study of Banner, it is available to 55,000+ employees across Banner's hospitals and medical offices in six states, and Banner had put it in the hands of every employee by the end of 2025. Its range covers communications, content creation, knowledge retrieval and complex document analysis, so both of the coordinator's tasks fall within what the platform handles. It is not reserved for physicians or limited to one department.